`choices[].message.refusal` and `choices[].message.audio` are OpenAI response fields that never carry a value in the Claude API's OpenAI SDK compatibility layer, the feature that lets an official OpenAI SDK call Claude models. Both are always empty. They differ from their neighbors in the `message` object: `role`, `content` and `tool_calls` are fully supported. Logic that waits for data in `refusal` or `audio` will not find any when the client targets the Claude API.